Kenji is writing a Rust assistant that queries a warehouse's MCP server. After running two lookups, he rebuilds Claude's reply from just its text and adds a separate message for each lookup's output. He wants to know what the conversation history should really look like.

The Rust client in the Model Context Protocol "Build an MCP client" tutorial (docs version 2026-07-28) adds two messages per round. First come the assistant's content blocks, exactly as they arrived, including the `tool_use` blocks that requested the tools. Next comes one user message holding every `tool_result` block from that round. Then the next request is sent:

```rust
messages.push(Message::assistant(content));
messages.push(Message::user(tool_results));

content = self.request_model(&messages).await?;
```

For Kenji's two lookups, that means one unmodified assistant message followed by a single user message containing both results.